**Q: My MCP server has to call a third-party service on each user's behalf. What are the very first steps on the server side?**

In the Model Context Protocol specification, version 2026-07-28, this is called external (third-party) authorization, and it runs through URL mode elicitation, the mechanism by which a server asks the client to send the user to a web address. Your server starts by acting as an OAuth client to the third-party service and generating an authorization URL. It then stores internal state that binds this elicitation request to the identity of the user.

This flow is separate from MCP authorization between the client and your server. A server MUST NOT rely on URL mode elicitation to authorize users for itself.